A blocked channel pattern in Claude Tag, an entry in **Blocked channel patterns**, takes priority over an **Auto-join channels** pattern that matches the same Slack channel. Patterns on the **Slack** page are the organization's, and each workspace inherits them. A workspace scope can add patterns of its own but can't remove the organization's. On an Enterprise Grid, extra conditions decide whether a blocked pattern can be relied on.